**I figured the best morning briefing from Claude Cowork would come from an open "tell me everything" request. Why bother being more restrictive?**

Two constraints make the briefing more useful. First, name the sections you want: on fire, due, waiting on me, and top three. That gives Claude a fixed shape that you can scan in thirty seconds. Second, set a length limit, so you get a briefing you'll actually read instead of another inbox. The suggested Claude Cowork prompt does both in two sentences:

```
Tell me what's on fire, what's due, who's waiting on me, and the three things I should do first. Keep it under a page.
```